**In the Claude Java SDK, how do keywords like `type` and `required` get onto `JsonOutputFormat.Schema.builder()`? The method name `putAdditionalProperty` confuses me.**

That method adds every keyword of a raw schema for structured outputs, the feature that makes Claude's response follow your JSON schema. Call it once per keyword, passing the keyword's name and a value wrapped in `JsonValue.from(...)`. `JsonValue` comes from `com.anthropic.core`. JSON Schema's own `additionalProperties` keyword is one more entry added the same way.

```java
Map<String, Object> properties = new LinkedHashMap<>();
properties.put("sku", Map.of("type", "string"));
properties.put("in_stock", Map.of("type", "boolean"));

JsonOutputFormat.Schema schema = JsonOutputFormat.Schema.builder()
    .putAdditionalProperty("type", JsonValue.from("object"))
    .putAdditionalProperty("properties", JsonValue.from(properties))
    .putAdditionalProperty("required", JsonValue.from(List.of("sku", "in_stock")))
    .putAdditionalProperty("additionalProperties", JsonValue.from(false))
    .build();
```

As in Anthropic's example, `"properties"` receives a `LinkedHashMap<String, Object>`, `"required"` a `List.of(...)`, and `"additionalProperties"` the value `false`, which every object in the schema needs.